Extra time granted for one model doesn't carry over to the rest. A Claude Platform vendor whose customers apply to Anthropic for zero data retention (ZDR) might want ZDR on that model early, which it gets by accepting the Platform Zero Data Retention terms. Ahead of accepting, it must split the traffic of any other covered models between its ZDR and 30-day-retention workspaces. Only the model that Anthropic named waits, and its traffic must be separated by its later date.